A Claude API conversation may show reasoning before one reply and none before the next. For example, Claude might think on the first turn, answer the second directly, and think again on the third. This mix is expected when Claude itself decides per request whether to think before answering, which is how adaptive thinking works. An application using it should not assume that every turn includes thinking.